A gateway, load balancer or observability tool in front of a Model Context Protocol (MCP) server may need to route or inspect a request, and it can do so without parsing the JSON-RPC body. Revision 2026-07-28 of the Streamable HTTP transport makes this possible by copying selected body fields into HTTP headers. A request whose body has `"method": "resources/read"`, for instance, also carries this header:

```http
Mcp-Method: resources/read
```

These mirrored values are known as the transport's request metadata headers.